Priya leads the platform team at a logistics company, and a developer has asked her to approve an add-on for the team's coding agents. Before she reads about its features, she wants two plain answers: which company built it, and whether Anthropic has marked it in any way.

The add-on is AWS Context, a plugin in the Claude marketplace, and its listing answers both questions. The maker is given as Amazon Web Services. The listing also carries the label "Anthropic verified". Priya can confirm this herself at claude.com/marketplace/plugins/aws-context, where the line "Made by Amazon Web Services" appears together with that label. In her approval note she records the plugin name, AWS Context, the maker, Amazon Web Services, and the "Anthropic verified" label.